A script that needs to parse the results of a Claude Code plugin check can receive the whole validation report as a single JSON object, and it can still rely on the command's usual exit codes, which don't change with the format. This output is available from Claude Code v2.1.259 onward. You request it by passing `--json` to `claude plugin validate`.

```bash
claude plugin validate <path> --json
```